Decoding every Claude API response twice, once into the typed struct and once into a loose map, is how a community-radio scheduling tool tracks which properties actually arrived. Its Go maintainer suspects the second pass is unnecessary.

It is. Response structs in the Anthropic Go SDK carry a special field named `JSON`, tagged `json:"-"`. It contains one `respjson.Field` of metadata for every property, along with an `ExtraFields` map for properties the struct does not define. This illustrative struct shows the layout:

```go
type Animal struct {
	Name   string `json:"name" api:"nullable"`
	Owners int    `json:"owners"`
	Age    int    `json:"age"`
	JSON   struct {
		Name        respjson.Field
		Owners      respjson.Field
		Age         respjson.Field
		ExtraFields map[string]respjson.Field
	} `json:"-"`
}
```

On any `respjson.Field`, `.Valid()` reports whether a non-`null` value was present and unmarshaled successfully, and `.Raw()` returns the raw JSON text.